**How a refusal on flagged traffic is recorded**

If one or more of the listed messages ended in a refusal, the Claude platform's beta Compliance API represents that with an object whose `type` is `"refusal"`, named `BetaComplianceReviewRefusalAction`. It is the one listed kind of action by Anthropic on the flagged traffic, though others can be added, and client code should tolerate unfamiliar ones. The type for these actions is `BetaComplianceReviewEnforcementAction`.

```
BetaComplianceReviewEnforcementAction = BetaComplianceReviewRefusalAction
```